The memory tool's multisession pattern is a concrete approach for building Claude agents whose work spans multiple sessions on Claude Platform. It addresses a design goal for such agents: their state artifacts, meaning the records of state that carry over between sessions, should be designed so that context recovery is fast when a new session starts.